Minutes before a demo of a garden-design agent, the presenter asks whether sketch uploads have working storage behind them. The engineer would like an answer without trying the whole app by hand.

Each self-hosted Claude Managed Agents server tests its file store, the storage behind the Files API preview, when it starts. The result is in the logs.

Kubernetes:

```bash
kubectl -n cma-server logs -l anthropic.com/role=server --tail=-1 | grep 'file store'
```

Docker Compose:

```bash
docker compose logs cma-server | grep 'file store'
```

There are three outcomes. `the file store works: the server wrote, read and deleted an object` means that the store is ready. `the file store failed its check` means that it is not, and the `error` field on that same line gives the cause. If neither line appears, read the logs to check that the server started at all.